**Worked example: planning a site list with Site Ranking in Claude**

A study team is planning a trial and uses Site Ranking, a service of the Medidata connector in Claude that predicts which sites align with enrollment goals during protocol or study planning. The team can do so because it subscribes to Medidata's Intelligent Trials/Study Feasibility application. The service is restricted to those subscribers, and each query has to match the subscription's access.

**Step 1: a first ranking.** The Site Selection Specialist, who builds preliminary site and investigator lists, gives Claude the planned phase and indication and asks for the top 20 predicted high-performing sites. Site Ranking takes those inputs and ranks sites by predicted enrollment rate.

**Step 2: tighter criteria.** The Clinical Feasibility Lead defines site criteria and validates the list against recruitment goals. She adds age, eligibility and number of study arms, then asks, "Which sites rank in the top 25% for predicted performance based on my specified criteria?"

**Step 3: geography.** The Study Manager, who makes the final decision on site approvals, wants a balanced footprint. He asks Claude for the geographical distribution of the top-performing sites, meaning the number of sites by country or region.

**Step 4: local detail.** A Country Manager validates proposed sites locally. She asks which sites are located in her country and requests the physical addresses of the top performers in the indication.

**Step 5: deeper analysis.** The predicted sites become the starting point for further work with Claude. The team asks, "Can you research which sites have access to advanced neuroimaging equipment like tau PET and the capability to perform lumbar punctures?"